**Disabling web tools in `agent_toolset_20260401`**

`agent_toolset_20260401` is the toolset type given to an agent in the Claude Managed Agents beta (header `managed-agents-2026-04-01`). Its `configs` list holds per-tool settings, and an entry with `"enabled": False` switches that tool off. Disabling both `web_search` and `web_fetch` leaves the agent with no web access. This Python call creates a lesson-writing agent configured that way:

```python
import anthropic

client = anthropic.Anthropic()
lesson_writer = client.beta.agents.create(
    name="lesson_writer",
    model={"id": "claude-sonnet-5-5"},
    system="You write middle school lesson plans.",
    tools=[
        {
            "type": "agent_toolset_20260401",
            "configs": [
                {"name": "web_search", "enabled": False},
                {"name": "web_fetch", "enabled": False},
            ],
        }
    ],
    betas=["managed-agents-2026-04-01"],
)
```